`DEBUG` set to `1` turns on Claude Code's debug mode, the equivalent of launching with `--debug`. Logs are written to `~/.claude/debug/<session-id>.txt`, or to the path set by `CLAUDE_CODE_DEBUG_LOGS_DIR`. Claude Code accepts only the truthy values `1`, `true`, `yes`, and `on`, so a namespace pattern like `DEBUG=express:*` that you set for another tool does not trigger debug mode.

```bash
export DEBUG=1
claude
```